During a noisy outage, Oluwaseun's alert relay kept trying to start automated debugging sessions, got refused, and hammered the server again every second. The relay calls the experimental routine fire endpoint of Claude Code on the web, `POST https://api.anthropic.com/v1/claude_code/routines/{routine_id}/fire`, which starts a run of a routine (a saved prompt, repositories and connectors).

The refusals were HTTP 429 with error type `rate_limit_error`. The endpoint returns this when an hourly fire limit has been reached, either for the routine (up to 30 fires per hour) or for the account (up to 100 API fires per hour across all routines). The response includes a `Retry-After` header that indicates when the window resets. Oluwaseun changes the relay to read `Retry-After` on a 429 and hold further requests until then, in place of its fixed one-second loop. Rate limits on this experimental API might change.